`ThinkingConfigAdaptive` is the Anthropic C# SDK class that selects adaptive thinking. In this mode the model decides dynamically when to think and how much. It is the recommended thinking mode for Claude 4.6+ models, a group that covers Fable / Mythos 5/5.1/5.2, Opus 4.6+ and Sonnet 4.6+. The object is assigned to the `Thinking` property of `MessageCreateParams`.

```csharp
Thinking = new ThinkingConfigAdaptive { Display = Display.Summarized },
```